Flashcards for a pharmacy exam are generated from streamed Claude replies and published as soon as the stream ends. Since a backup model now handles refusals, the developer assumes every finished stream holds an answer.

That assumption is unsafe. Server-side fallback, in beta on the Claude API and Claude Models on Google Cloud (Anthropic managed) with the header `server-side-fallback-2026-07-01`, retries a refused request on another model, yet a refusal remains possible. The stop reason on the `message_delta` event reveals it. In the Python SDK, over a `stream=True` response:

```python
refused = False
for event in stream:
    if event.type == "message_delta":
        refused = event.delta.stop_reason == "refusal"
```

When `refused` is true, no model answered. The streamed text should be discarded and no card published.